**I'm reviewing our backend config before we manage Anthropic resources with Terraform. What checklist should the state storage pass?**

For the Anthropic Terraform provider, keep state in a remote backend and confirm six properties:

1. It is encrypted.
2. It is versioned.
3. It logs access.
4. It controls access.
5. It supports locking.
6. Only the pipeline that applies the configuration can read it.

The last item is the strictest, because it rules out read access for anyone or anything other than that pipeline. S3 with a KMS key and least-privilege IAM is one example of a suitable setup. Separately, keep `.tfstate` files out of version control.